**Q: Some of my colleagues don't use the terminal. They work on claude.ai or in Cowork. Do I need a separate build of my Claude Code plugin for them?**

A separate folder isn't needed. The same plugin folder you build for Claude Code, meaning the directory of components plus its `plugin.json` manifest, also installs on claude.ai and in Cowork.

The catch is that those products use a different subset of components, such as skills, agents, hooks, and MCP servers, than Claude Code does. Don't assume every piece that works in your Claude Code session carries over. Check which components claude.ai and Cowork support before you tell colleagues what the plugin will do for them.